Model Context Protocol (MCP) shifts two burdens from the developer's server to MCP Servers: tool definitions and tool execution. A tool for Claude such as get_repos consists of a schema and a function. With MCP, both parts live in an MCP Server, a wrapper around an outside service such as GitHub, and the developer's server becomes an MCP Client that connects to it rather than defining and running the tool itself.